Kwame administers developer accounts at a regional bank's software group. His manager wants an inventory of the Claude API keys in their organization, plus a way to look up any single one later.

Two Claude API endpoints fit the request. List API Keys works on the collection:

```http
GET /v1/organizations/api_keys
```

Retrieve API Key (Admin API) retrieves information about a single API key in the organization, looked up by its ID:

```http
GET /v1/organizations/api_keys/{api_key_id}
```

Both are GET requests under the same path, and the second adds the key's ID in place of `{api_key_id}`. Kwame builds the inventory from the list call and uses the retrieve call when someone asks about one specific key. Retrieve API Key requires an Admin API key, and it never returns the key's secret value.